Two senior engineers share a board-game rules explainer, and both can already do all the daily work: prompts, bulk jobs, uploads. One of them is now taking over company-wide duties, such as reviewing usage analytics and handling external keys. She asks whether moving up a level means holding two grants so that she keeps her everyday abilities.

One grant is enough. In Claude Models on Google Cloud (Anthropic managed), `roles/claude.admin` (display name Claude Admin) contains everything in `roles/claude.user`. The difference between the two is a set of permissions checked on the Anthropic organization, for example `externalKeys.*` and `usageAnalytics.list`. Claude User covers permissions on workspace resources and stops there.

She receives `roles/claude.admin` on the Google Cloud project and keeps sending messages and running batches as before. Her colleague, whose work stays within workspace resources, remains on `roles/claude.user`.